**Q: I saved an ID from an earlier run of my TypeScript Agent SDK app. Do I pass it as `sessionId` to pick the conversation back up?**

No, continuing an earlier session is the job of `resume`. The TypeScript Agent SDK (`@anthropic-ai/claude-agent-sdk`) has three similarly named string options, and each one does something different:

- `resume` takes the ID of the session you want to resume.
- `resumeSessionAt` takes a message UUID and resumes the session at that specific message.
- `sessionId` assigns a UUID of your choosing to the session. Without it, the ID is generated automatically.

For your case, put the saved ID in `resume`:

```typescript
import { query } from "@anthropic-ai/claude-agent-sdk";

for await (const message of query({
  prompt: "Continue where we left off",
  options: { resume: savedSessionId },
})) {
  console.log(message);
}
```

Both `resume` and `resumeSessionAt` are `undefined` by default.